A consultant reviewing a client's pull request sees a block that lists an agent's stored memories and wonders which settings can be tuned and where the results end up. The block uses `anthropic_beta_bedrock_memories`, a data source in the public beta Anthropic Terraform provider.

Besides the required `memory_store_id`, it accepts five optional arguments: `betas` (extra header values), `depth` (how far down to list), `max_items` (a cap on items fetched), `path_prefix` (a path filter) and `view` (whether content is included). The results arrive in `items`, a read-only attribute list, so the configuration reads it and never sets it.

```hcl
data "anthropic_beta_bedrock_memories" "notes" {
  memory_store_id = "memstore_..."
  path_prefix     = "/notes/"
  depth           = 1
  view            = "basic"
  max_items       = 50
}

output "listed" {
  value = data.anthropic_beta_bedrock_memories.notes.items
}
```